To work on the React user interface of Anthropic's Excel Demo, a Claude Agent SDK desktop sample meant for local development, look in `src/renderer/`. Code for the Electron main process is in `src/main/`. The Python examples, such as `create_workout_tracker.py` and `create_budget_tracker.py`, along with the Excel agent setup, are found in `agent/`. At the top level of the `excel-demo/` folder is `package.json`.